**Organization and access**, found under **Organization settings** in claude.ai, is where a Claude Enterprise organization configures its IP allowlist (beta). The direct address is claude.ai/admin-settings/organization#ip-allowlist. An owner or primary owner turns on the **IP allowlist** toggle, clicks **Add IP range**, enters comma-separated addresses or ranges, and presses Enter. The last action is to click **Save** and confirm, and nothing changes until then. Admins in a Claude Enterprise organization can't change the list.